Cleaning up old firewall entries seemed like a tidy part of the upgrade at a recipe-publishing company. Its developer planned to rename every rule that mentioned `/cma-onprem/` so that it matched the new path, leaving a single set of rules for the editorial agents.

Renaming would break things. When self-hosted Claude Managed Agents is upgraded from 0.16.0 or earlier, the new release calls `/cma-server/` paths, so each proxy or firewall rule for `/cma-onprem/` needs a matching copy for `/cma-server/`. Without the copies, requests to the new release can fail.

The `/cma-onprem/` rules have to stay, though, because old sandboxes still use those paths and so does the console on the server. The correct result is two parallel sets of rules. The developer adds the new set while the old release is still running.